A sales rep drafts a first email to a prospect and tries to sound confident, approachable, direct, data-driven and innovative in every line. The result feels crammed. The brand-voice-enforcement skill in Tribe AI's Brand Voice plugin for Claude Cowork calls this a mistake: "Applying all voice attributes at maximum intensity." Voice attributes are the traits that define a brand's personality, and the skill holds that not every one needs to shine in every sentence. Instead, 2-3 attributes should lead for the content type.

The skill's own cold outreach example shows how. Only three constants are active there: Confident (lead with a strong value claim), Direct (get to the point in sentence one) and Approachable (don't sound like a robot). The rep picks the two or three traits that suit the email and lets the others recede.